`kubernetes/egress/Dockerfile` builds the image of `cma-egress`, the egress gateway for self-hosted Claude Managed Agents on Kubernetes. With the `REGISTRY`, `TAG`, and `PLATFORM` variables from your Kubernetes deployment set, build and push it:

```bash
docker buildx build --platform "$PLATFORM" -f kubernetes/egress/Dockerfile -t "$REGISTRY/cma-egress:$TAG" --push .
```

Before this first install step, disable automated sync if Argo CD or a similar tool manages the deployment. Otherwise the tool can revert your edits and restart things that you stopped. Keep sync disabled until everything is running again and what the tool deploys from matches what you deployed.